The message “No Claude usage found in Microsoft Foundry for this subscription” follows a successful verification of an Azure subscription that Claude Platform's Verification Portal then doesn't link. Confirm that you really use Claude in that subscription. With no Claude model deployed there, the fix is to deploy one and link again; with a model already deployed, contact your account team. One exception overrides this: if your own customers use Claude through your product, go to the account team without linking again.